Replies that fit comfortably on Claude Haiku 4.5 might be cut off on Claude Haiku 5.5, and cost estimates may no longer hold. Identical text now takes more tokens. A 2,000 by 1,500 pixel image costs about 2.5 times as many visual tokens as it did on Claude Haiku 4.5. Adaptive thinking also runs when a Messages API request leaves out `thinking`. The fix is to recount prompts on the new model, redo the estimates, and reconsider each `max_tokens` value.